The Monta plugin for Claude covers a range of EV charging tasks, according to its Claude marketplace listing. Users can list sites and charge points, inspect charges along with their cost breakdowns, and pull charger and utilisation reports. The listing also says users can investigate failed or stuck sessions and manage teams, price groups and webhooks. All of this goes through the Monta API.